"Will we be locked out the moment you click it?" That was the question from Tomás, a translator halfway through a long equipment manual, when his agency's director said she planned to stop paying for Claude. The director had been putting off the cancellation so that his work wouldn't be interrupted.

The agency is on a Claude Team plan, and canceling it doesn't cut anyone off on the spot. After cancellation, the team continues to have access to Claude until the end of the current billing cycle. The director, as an Owner, can go to Organization settings > Billing and cancel today, which stops the charge for the next cycle. Tomás keeps working in Claude through the rest of the current cycle, provided he stays a member, since removing a member ends that person's access immediately.